Passing `initial_events` to `client.beta.sessions.create` in the Python SDK creates a Claude Managed Agents (beta) session and sets it working in one call. This example seeds the session with a single `user.message` event whose `content` is one `text` block, using an `agent` and an `environment` created beforehand:

```python
seeded_session = client.beta.sessions.create(
    agent=agent.id,
    environment_id=environment.id,
    initial_events=[
        {
            "type": "user.message",
            "content": [
                {"type": "text", "text": "List the files in the working directory."}
            ],
        },
    ],
)
```

The session is the agent's instance within that environment.